Once a PDF is stored through the Files API and its upload result is held in `uploaded`, a question about it takes a single request. The prompt and the file reference travel together as two blocks in one user message, and a loop over the reply prints each block whose type is `"text"`.

```typescript
const response = await client.messages.create({
  model: "claude-opus-5-6",
  max_tokens: 16000,
  messages: [
    {
      role: "user",
      content: [
        { type: "text", text: "Summarize the key findings in this report." },
        {
          type: "document",
          source: { type: "file", file_id: uploaded.id },
          title: "Q4 Report",
          citations: { enabled: true },
        },
      ],
    },
  ],
});

for (const block of response.content) {
  if (block.type === "text") console.log(block.text);
}
```

The TypeScript method is the ordinary `client.messages.create`, sent without any beta header.